A building inspector uses two Windows machines: an old field laptop and a new office workstation. Yesterday IT restricted Claude because the laptop can't run the app's virtual machine. Today Claude's agentic workspace is gone from the workstation too, although that computer passes every check.

This is expected in Claude Desktop for Claude for Government. IT set **Claude Desktop home** to **Chat only** under Product availability, and that setting is tied to the user, not to a device. It applies on every computer the inspector signs in on, so he loses Cowork (the agentic workspace in Claude Desktop) even on a machine that is ready for it.

Administrators should weigh this before assigning **Chat only** to people with several computers. Once the laptop meets the Cowork virtualization requirements, they reset **Claude Desktop home**.